`DisableKey` is what AWS IAM checks when a caller sends `DELETE /v1/organizations/external_keys/{id}` on Claude Platform on AWS. Its counterpart for `POST /v1/organizations/external_keys` is `RegisterKey`, so neither action uses the verb `Delete` or `Create`. The other external key actions are `ListKeys` (`GET` on the collection), `GetKey` (`GET /{id}`) and `UpdateKey` (`POST /{id}`). All five sit in the `aws-external-anthropic` namespace and are CloudTrail Management events.